Thomson Reuters, Zapier, and Jamf are among the customers running Claude Cowork in production, according to Anthropic. The three companies supply customer examples for a practical guide about deploying Claude Cowork across a business, which also covers use cases, timelines, and lessons. Anthropic published it under the title "Deploying Claude across your organization: How Anthropic uses Cowork".